Claude Managed Agents is billed on two dimensions: tokens and session runtime. Tokens consumed by a session are charged at the model's token rates, and runtime is listed at $0.08 USD per session-hour while the session's status is `running`; these rates don't apply on Amazon Bedrock, where AWS does the billing. For self-hosted Claude Managed Agents, pricing is obtained by contacting your Anthropic account team.